**Can I keep the built-in agent toolset but drop a couple of tools in Terraform?**

*I assumed the toolset was all or nothing.*

Tools can be disabled one at a time. In the Anthropic Terraform provider (beta), an `anthropic_beta_agent` resource bundles a model, a system prompt and `tools`. The built-in toolset is the entry keyed `agent_toolset_20260401`, and its `configs` list holds the per-tool switches:

```hcl
resource "anthropic_beta_agent" "researcher" {
  name = "offline-assistant"

  model = {
    id = "claude-opus-5-6"
  }

  system = "You are a concise, careful assistant."

  tools = [
    {
      agent_toolset_20260401 = {
        configs = [
          { web_search = { enabled = false } },
          { web_fetch = { enabled = false } },
        ]
      }
    },
  ]
}
```

Here web search and web fetch are off. Note that `model` is an object with an `id` field. Your organization needs access to Claude Managed Agents to apply this.